**Self-hosted sandboxes and zero data retention**

Self-hosted sandboxes, a beta feature of Claude Managed Agents that moves tool execution to your infrastructure, are not eligible for zero data retention (ZDR). The one exception is self-hosted Managed Agents under Legacy ZDR. A Managed Agents session is a stateful resource, and its transcript persists until you delete it. Running tools on your own hosts does not change that retention behavior.